**Spend caps do not separate trust levels**

Two workloads on Claude Managed Agents (beta), one reading outside tickets and one trusted with internal work, are not kept apart by their budgets. A budget limits cost, and below the cap it does not restrict the agent's actions. Nor are they apart if one credential reaches multiple workspaces, as the holder may operate in each. Separation comes from a workspace per trust level, with each workload confined to its own by a Workload Identity Federation rule enabled only there or, failing that, by an API key scoped to that workspace.